A single API separates Zoom's two classic read scopes for TSP accounts. Listing a user's TSP accounts and getting one of them are associated with both scopes, according to the OAuth scope list in the Zoom plugin for Claude in Anthropic's knowledge-work-plugins repository. "Get account's TSP information" is not listed under `tsp:read`; of the two read scopes, the one that includes it is `tsp:read:admin`.